**A filled-in form isn't always a yes**

During testing, Hana notices that her travel agency's Model Context Protocol (MCP) server books a trip as soon as any reply to its confirmation prompt comes back. A tester left the confirmation box unticked, submitted the form and still got a reservation.

The prompt uses elicitation, the MCP feature that lets a server ask the user for input while processing a request. The server should not carry out the action if the user declines, cancels or answers no. Under protocol version `2026-07-28`, the tester's retried `tools/call` carried this:

```json
"inputResponses": {
  "bookingConfirmation": {
    "action": "accept",
    "content": { "confirmBooking": false }
  }
}
```

The `accept` action means that the user provided the information, yet the answer inside is no. Hana's handler therefore needs two checks. It skips the booking when `action` is `decline` or `cancel`, and also when `confirmBooking` is `false`.